**`max_iterations` and its language variants**

`max_iterations` is the optional limit on how many times the beta tool runner in Anthropic's SDKs goes around its loop of Claude responses and tool executions. Four languages use a different form of the name:

| SDK | Option |
|---|---|
| C# | `maxIterations` |
| PHP | `maxIterations` |
| Java | `.maxIterations()` |
| Go | `MaxIterations` |

Without this option, the runner continues until Claude sends a message with no tool use or your code breaks out.